Some teams want a committed Claude app eval to carry everything it needs, including the means to rebuild its HTML report. For evals produced by `/claude-api build-eval`, the report builder normally lives in the claude-api skill, outside the repository. One dependency-free file of 15 KB closes that gap when it is copied into the committed eval directory: `shared/evals/report/build-report-lite.mjs`.